**Starting a program diagram with nothing to upload**

Three details get a program's causal logic drawn in a chat: the people served, the activity, and the intended outcome. They fit in one or two sentences typed into the prompt, and no file has to be attached. From that short description, Claude works out the steps in between and draws the theory of change as connected boxes and arrows. A program officer with no documents at hand can therefore begin right away.